Through the Models API, code can query the limits and capabilities of Claude Fable 5.2, whose Claude API model ID is `claude-fable-5-2`. The lookup is programmatic, so software can obtain the information itself without a person reading a specification table. As published, Claude Fable 5.2 has a context window of 1M tokens, a max output of 128K tokens, and takes text and images as input while producing text.